**Got my client and params built in Rust. Which call sends it, and how do I get at the reply text?**

In the Anthropic SDK for Rust (public beta, version 0.1.0 and later), `client.messages().create(params).await?` sends the request to the Claude API and returns a message. Calling `message.text()` on that value gives you the text of the response:

```rust
let client = Client::from_env()?;
let params = MessageCreateParams::new(
    Model::ClaudeOpus5_6,
    [MessageParam::user("Hello, Claude")],
    1024,
);
let message = client.messages().create(params).await?;
println!("{}", message.text());
```

Because the call is awaited, this code belongs inside an async function, such as a `main` marked `#[tokio::main]` that returns `anthropic::Result<()>`. The default HTTP client requires a tokio runtime.